**First time submitting a connector to Claude's directory. How long is the form, and will I lose everything if I go back a page?**

The developer portal at claude.ai/directory/manage, open to anyone on a paid Claude plan subject to role and organization requirements, takes an MCP connector submission in ten steps:

1. Connection
2. Tools
3. Listing
4. Use cases
5. Company
6. Authentication
7. Data handling
8. Test & launch
9. Compliance
10. Review and submit

Going back is safe. Progress saves automatically in your browser as you move between steps, so you can return to an earlier step without losing work. That holds within a browser session.